**Q: Since the Agent Proxy for Claude Code self-hosted environments runs in our own network, nothing it handles reaches Anthropic, right?**

That isn't correct. The self-hosted Agent Proxy does run in your network, where it adds credentials from your organization's Claude Tag bundles to the requests that sessions make. It also sends request details to Anthropic, including its checks and the GitHub traffic it relays. What Anthropic receives can include secrets your sessions send, such as cookies, API keys in headers, and query-string tokens.

The proxy is in public beta and needs Claude Tag. It is the recommended default unless its limits rule it out. Self-hosted environments, which run Claude Code cloud sessions on your infrastructure, are also in public beta, on Team and Enterprise plans, and off by default.